How does a Python application opt in to cache read pricing for retries after a Claude refusal? It calls the beta form of the Messages method and names the beta in the request:

```python
client.beta.messages.create(
    model=model,
    max_tokens=1024,
    cache_control={"type": "ephemeral"},
    messages=messages,
    fallback_credit_token=token or anthropic.omit,
    betas=["fallback-credit-2026-07-01"],
)
```

Here `token` is the credit token taken from a refusal, if there is one. The last argument supplies the required header for fallback credit, a beta feature of Claude Platform: `fallback-credit-2026-07-01`.